**Three operating problems and three responses at Montgomery County Food Bank**

Montgomery County Food Bank in Texas sends 96% of donations directly to programs, so non-food work strained its lean budget. Its Claude customer case study describes three such burdens and what the food bank did about each.

| Area | Problem | How Claude was used | Reported change |
|---|---|---|---|
| Warehouse | About 25% of inbound pounds were non-nutritious, such as paper goods, bicycles and pool floats, and took hours to sort. | Claude parsed exports from the older inventory system to show which mixed-load items were worth sorting in house. | Pallet-size cartons of the rest went to other agencies, keeping staff and volunteers on food. |
| Fleet | Every requested delivery time was accepted, so drivers and operations staff serving 96 partner agencies built up overtime. | Claude helped analyze routing, shift patterns and delivery requirements. | Start times were staggered, and biweekly driver and warehouse associate overtime fell from 99 hours to 11. |
| Records | Donor, email and volunteer records sat in separate platforms, and third-party import tools did not close the gaps. | Jay Martin and Stephanie Arend began matching records across the three platforms with Claude Fable. | Email bounces fell. |

President and CEO Scott Burns described the earlier warehouse habit this way: “Our default was to sort everything, so we were spending a lot of volunteer and employee time on things that aren’t value add for our primary mission, which is food.” In the fleet, staggered starts meant that overtime no longer fell on the same few drivers. Martin is the food bank's Marketing and Communications Manager and Arend its Data Analytics Manager; their team keeps donor records, which hold personal information, out of Claude.